**How do I manage my own storage locations through the Zoom Video SDK API?**

Those calls fall under Bring Your Own Storage (BYOS). To update the BYOS settings themselves, send `PATCH /videosdk/settings/storage`. Storage locations have a collection path, where GET lists them and POST adds one, and an item path keyed by `storageLocationId`, where GET reads a location, PATCH changes it and DELETE removes it.

```
PATCH  /videosdk/settings/storage
GET    /videosdk/settings/storage/location
POST   /videosdk/settings/storage/location
GET    /videosdk/settings/storage/location/{storageLocationId}
PATCH  /videosdk/settings/storage/location/{storageLocationId}
DELETE /videosdk/settings/storage/location/{storageLocationId}
```

These six operations make up the Byos Storage tag in the inventory of the partner-built Zoom plugin for Claude.